**Q: The value my gateway needs is buried inside an object argument of my MCP tool. Do I have to flatten the schema to expose it as a header?**

Flattening isn't necessary. SEP-2243 (created 2026-02-04, status Final), the Model Context Protocol proposal that standardizes headers for the Streamable HTTP transport, says the `x-mcp-header` annotation MAY be applied to properties at any nesting depth within the tool's `inputSchema`, not only to top-level ones. That annotation tells the client to copy the property's value into an `Mcp-Param-{name}` header.

The other constraints still hold for a nested property: its type must be integer, string or boolean, and the annotation's value must be case-insensitively unique among all `x-mcp-header` values in the `inputSchema`. Consult the current MCP specification for changes made after finalization.